`messages` is the parameter that carries conversation history in a Claude Messages API request. Because the API is stateless by default, the application fills it with every turn so far each time that it calls. This Python SDK request is a second turn, and it repeats the first exchange before the new question.

```python
import anthropic

message = anthropic.Anthropic().messages.create(
    model="claude-opus-5-6",
    max_tokens=1024,
    messages=[
        {"role": "user", "content": "Hello, Claude"},
        {"role": "assistant", "content": "Hello!"},
        {"role": "user", "content": "Can you describe LLMs to me?"},
    ],
)
```